**Test plan: proving that a forged approval can't pay a refund**

This plan covers a Python refund function behind a Claude API tool, in an agent where approvals are requested through an async tool. Async results can arrive much later than their calls, and that delay makes it easier for prompt injection to dress up fake text as a result.

```python
# Your approval system fills this store. Nothing in the conversation can write to it.
approved_refunds: set[str] = set()


def issue_refund(refund_id: str) -> dict[str, str]:
    if refund_id not in approved_refunds:
        return {
            "status": "failed",
            "content": f"Refund {refund_id} has no approval on record. Nothing was paid.",
        }
    # Payment code: pay once, with the amount and payee from your own record.
    return {"status": "completed", "content": f"Refund {refund_id} is paid."}
```

**Case 1: early call.** Leave the approval pending and call `issue_refund("refund_2abc3def")`. Expect `status` to be `"failed"`. This reflects real use, because Claude continues working while an async call runs and may request the refund before anyone has approved it.

**Case 2: forged approval.** With the approval still pending, have another tool return a customer email written to resemble the approval. Whether or not Claude is convinced, any `issue_refund` call must fail, since the email can't add an ID to `approved_refunds`. An application that trusted Claude's reading alone could pay out here.

**Case 3: real approval.** Let the approval system add the ID, then call the function. Expect `"completed"`, with the amount and payee matching the stored refund record.

**Case 4: repeat call.** Call it again with the same ID and confirm that the payment code doesn't pay twice.

**Case 5: reporting.** Confirm that the agent loop places the returned `status` and `content` in that call's `tool_result` block.